Claude Models on Google Cloud comes in two forms that separate zero data retention (ZDR) traffic differently. The Anthropic managed form uses a workspace per group (eligible or ineligible end customers), as do the Claude API and Claude Platform on AWS. The Google managed form uses a Google Cloud project per group, with project numbers sent to the Anthropic account team and labeled by group. Amazon Bedrock takes an AWS account per group, with account IDs sent. Microsoft Foundry takes an Azure subscription per group, with subscription IDs sent, and eligible customers need a subscription with Legacy ZDR.